Matching a message under investigation to your own logs is possible if you stored the `id` of each Messages API response. In Enterprise Frontier Safeguards (beta), the Safety Case file (Anthropic's request to investigate messages) repeats that value, such as `msg_01XFDUDYJgAACzvnptvVoYEL`, in `transcripts[].item_id`. The sending user profile may appear as `transcripts[].user_profile_id`, but don't count on it, since the key can be missing even when you supplied a profile. Any additional files Anthropic provides about the case are listed by object key in `derived_data_object_keys`, which is `[]` when there are none.